Running a Bash command inside the sandbox no longer earns it approval through `sandbox.autoAllowBashIfSandboxed` when auto mode is on, and an ask rule on all of `Bash` now prompts for sandboxed commands too. Similarly, a hook that belongs to a skill, a command or an agent can't grant an approval that auto mode accepts; hooks defined in settings or plugins keep that ability. Both changes to auto mode shipped in Claude Code 2.1.345.